**Decision guide: changing or removing a Claude Managed Agents session budget**

A session budget caps a Managed Agents session's list cost, the total of its consumption at public list rates. Once the session exists, a budget update can take only two forms, changing the cap or removing the budget.

**You want more room but still want a limit.** Change the cap. Choose the new value from the session's reported `usage.list_cost`, since consumed cost typically ends up slightly beyond the old `max_list_cost` at the pause.

**You want a tighter limit.** Change the cap downward. Whether it moves up or down, the value has to be strictly greater than consumed list cost. Otherwise the API answers 400 with `budget.max_list_cost must be greater than the session's consumed list cost`.

**You no longer need any limit.** Update the session with `budget: null`. The `session.updated` event reports this as `budget: null`, with no separate flag. The step is permanent, because a removed session budget can never be re-added.

**The session's usage now includes a model without a list price.** Changing the budget is rejected in this case, and removal is the way to resume. At creation time, an unpriced model on the agent or on any roster agent (an agent it may delegate to), including the advisor's model, makes a budgeted create fail with a 400.

**The session was created with no budget.** Adding one returns a 400. A cap can only be set when a session is created.

**The budget belongs to a scheduled deployment.** Different rules apply. A deployment's budget is copied onto every session it fires, and on the deployment it can be cleared and later added again.